**Q: Once the Claude Enterprise cost settings are configured, is there an ongoing routine Anthropic suggests, and how often should I run it?**

Anthropic suggests one, on a quarterly rhythm. Its webinar "Controlling Cost and Maximizing Value: Guidance for Enterprise Admins" teaches what it calls a simple operating loop for admins to run each quarter, in four steps:

1. Set defaults.
2. Monitor.
3. Share results back.
4. Adjust.

The webinar places this loop under "Prove the value," together with the Claude Code Value tab (beta) in the Claude Enterprise analytics dashboard. Because it is a loop, the four steps are repeated each quarter rather than done once at setup.